A logistics company runs several cooperating agents on Claude Fable 5.2 that schedule deliveries and leave notes for later sessions. Over time they have begun pausing for sign-off on ordinary steps. In their memory, the developer finds "never retry", written during a carrier outage that ended long ago.

Cautious instructions can accumulate from past sessions through memory, notes and instruction files. That backfires when Claude Fable 5.2 follows them closely and asks for approval it doesn't need. In early testing, Anthropic saw the pattern mostly when several agents worked together.

The remedy is to remove outdated instructions from the agent's context. The developer deletes "never retry" and other notes that are no longer relevant, and makes the change in new conversations only. The company keeps its own confirmation step for risky or irreversible actions.